Deprecated, in Anthropic's model lifecycle, marks a Claude model that is still functional but no longer recommended. Two things accompany the status: Anthropic provides a recommended replacement, and it assigns a retirement date, after which requests to the model fail. The status also carries a warning, since deprecated models are likely to be less reliable than active ones, which are fully supported. Moving workloads to an active model maintains the highest level of support and reliability.